**Dropping the `thread` field automatically after a refusal**

Some applications would rather lose the smaller requests of a message thread (beta) than show users an error. For them, Anthropic's SDK thread helper can react to a `thread_unsupported_request` by omitting `thread` from that turn onward, for the rest of the conversation. Out of the box it does no such thing, and the error surfaces in calling code, as does `thread_fingerprint_mismatch`, the 400 for changing a fixed field like `thinking`. The setting that enables the fallback is `continue_unthreaded`, and mismatch errors still need a handler.